**Once a scheduled run kicks off successfully, how do I follow what the agent does? I'd rather not poll.**

Start from the deployment run, the record that Claude Managed Agents (beta) creates when a scheduled deployment attempts a trigger. A successful one produces an active session and contains its `session_id` (`sessionId` in Java, `sessionID` in PHP, `SessionID` in C# and Go). To follow that session's lifecycle, track its events through the event stream or through webhooks.

Webhooks cover the deployment level as well. Deployment lifecycle changes, such as being paused, unpaused or archived, arrive as Deployment events, and the outcome of each scheduled run arrives as Deployment run events. That gives you both levels without polling.